**Can a Slack prompt to Claude edit HubSpot records?**

A marketing team asking Claude about leads in Slack may wonder whether a prompt could alter its CRM data. With HubSpot, such prompts retrieve records without modifying them. Asking which leads lack an owner returns a list in the thread, and it does not assign an owner to any of them. The reason is the kind of access granted at setup: read scopes are what the Claude Tag HubSpot connection is created with.